**My dynamic workflow has a boring extraction step and a tricky judgment step. It seems wasteful to run both on the same model. Am I stuck with one?**

You aren't. In a Claude Code dynamic workflow, every agent runs on your session's model by default, but the orchestration script that Claude writes can route a given stage to a different model. Your case matches the intended pattern: a cheaper model for mechanical extraction, and the strongest one for the hard judgment calls. You steer that routing from your prompt, so describe the stages and say which kind of model each should use. If you want one model across all agents instead, the `CLAUDE_CODE_SUBAGENT_MODEL` environment variable overrides them all at once.